Unless `--web` is on the command line, `ant beta:sessions connect` (`ant` CLI 1.32.0 or later) depends on an interactive terminal to attach to a Claude Managed Agents session. The `--web` flag opens the Claude Console's session viewer in a browser in place of the terminal view. For scripts, the `ant` CLI offers two other commands to use: `ant beta:sessions:events stream` and `ant beta:sessions:events send`.